**Q: I like my demand letters to sound forceful, with words like "repeatedly" and "improperly." Does the /demand-draft skill in claude-for-legal write that way?**

No, its drafting rules steer away from that style. The skill, part of Anthropic's litigation-legal plugin, has a rule titled "Specificity over adjectives," under which a dated statement of what the recipient did is preferred to a characterization of it. Its own comparison is that "On March 14, 2026, you sent X" beats "You repeatedly and improperly sent X." The reason it gives is that adjectives are "the draftsperson's tell that the facts are thin." So the skill directs Claude to state the act and its date.